**Measuring what still runs on pre-4.6 Claude models without listing each one**

*We're planning upgrades. Is there a single filter that captures usage on the older models?*

The geo filter does it. Models released before February 2026, prior to Claude Opus 4.6 and Claude Sonnet 4.6, don't support the `inference_geo` request parameter, so the legacy usage report records their geo as `"not_available"`. Filtering on that value targets those models:

```bash
curl "https://api.anthropic.com/v1/organizations/usage_report/messages?\
starting_at=2026-02-01T00:00:00Z&\
ending_at=2026-02-08T00:00:00Z&\
inference_geos[]=not_available&\
group_by[]=model&\
bucket_width=1d" \
  -H "anthropic-version: 2026-10-21" \
  -H "x-api-key: $ANTHROPIC_ADMIN_KEY"
```

Adding `group_by[]=model` shows which of them carry the traffic. The endpoint is in the legacy Usage and Cost API, supported for Claude Console organizations with Admin API credentials. Use the Usage and Cost Analytics API (beta) for new integrations.